Tomasz builds an assistant that fills in shipping forms on a warehouse PC and also looks up orders through a separate tool. One worry nags him: if a click on the address field fails, will the typing that follows land in the wrong box? He has started sketching his own guard around each step.

With the beta tool runner in the Anthropic Python SDK (`Anthropic().beta.messages.tool_runner`), that guard is already there for the `computer_toolset_20260801` computer toolset. The runner executes a turn's computer actions in order and stops at the first one that fails or is refused. If the `left_click` fails, the `type` that comes after it in the same turn does not run.

The stop covers computer actions only. Other tools in the turn still run, so Tomasz's order lookup goes ahead even when the click before it failed.